A script that prints message batch IDs shouldn't stop when the first page of results runs out. Because Claude API list methods are paginated, something has to fetch the later pages, and the Anthropic Ruby SDK can do it for you. Make the list call once, then iterate with `auto_paging_each`, which comes with each list response and requests further pages as needed.

```ruby
anthropic = Anthropic::Client.new
page = anthropic.messages.batches.list(limit: 20)
page.auto_paging_each { |batch| puts(batch.id) }
```